Claude for Education is Anthropic's Claude offering for universities. The people who set up and manage a university's Claude for Education account hold one of three roles: Admin, Owner, or Primary Owner. Their work includes preparing single sign-on, choosing which Education features to use, and arranging support paths. Students, faculty, and other users of the account have their own set of FAQs in the Claude Help Center.